**Writing a runbook for enabling Cyber Verification Program access levels. What should it warn people about?**

Start with the location. Once your organization is approved for Anthropic's Cyber Verification Program, access levels are turned on under **Access on linked accounts**, on the program's page in the Verification Portal. This is done for each linked AWS account or Google Cloud project, meaning one that you've proved you administer. Three warnings belong in the runbook. The portal can ask for billing details first. A change can take some time to reach the account. And with Enterprise Frontier Safeguards (EFS), some platforms need different steps, so read "Use the Cyber Verification Program with Enterprise Frontier Safeguards" before starting.